`unrestricted`, `restricted`, and `banned` are the values of `enforcement_status`, the field that condenses a Claude Platform user profile's open enforcement actions (Anthropic's restrictions and bans) into one word. With `unrestricted`, the profile shows no open action. With `restricted`, one or more actions are open and none is a ban. With `banned`, a ban is open. Anthropic can add values, so code should handle one it doesn't recognize.